Two prompts for a real-estate listing generator built on the Claude API score a few points apart. The developer has been deciding by gut feel whether such gaps are real or luck, and wants a number to settle it.

That number is the eval's noise floor on the target metric. It is the half-width of the 95% confidence interval for the paired difference, the difference between two variants scored on the same cases. It is taken at the current n × R, where n is the number of cases and R is the number of reps (repeat runs per case).

The developer computes it from the baseline run, using the rep count that the run actually had. If the baseline ran each listing case twice, R is 2, even when more reps are planned. The result shows whether the eval can resolve a gap of a few points.